Sending two things at once doesn't mean that the agent meets them in the order a developer expects. In a Claude Managed Agents session with async tools, which are in beta, a client might return a tool call's result and attach a system-level message to it. That message can already be in effect while the script's output is still unread by the agent. The event with this timing is `system.message`, when it accompanies a call's result.